**Is the claude.ai system prompt for Claude Opus 5.6 public?**

Yes. On claude.ai and in the Claude apps, Claude Opus 5.6 (`claude-opus-5-6`) runs with a system prompt, a set of instructions that frames its conversations, and Anthropic makes that text available to read. A developer curious about what instructions the model works under in those products does not have to guess. The place to look is the release notes of Claude Platform, in the section devoted to system prompts, under the Claude Opus 5.6 entry.